An associate at an investment bank has a pitch deck due and worries that its wording sounds too conversational for a client. She wants a list of what to change and what to write in its place.

The IB Terminology Reference is that kind of list, where IB stands for investment banking. It is the file `references/ib-terminology.md` inside the ib-check-deck skill of the pitch-agent plugin, in Anthropic's GitHub repository anthropics/financial-services. It has three parts. The first is a table that pairs casual words with professional replacements, such as "big deal" with "transformative transaction". The second lists language patterns to avoid, including contractions and first-person phrasing. The third gives preferred phrasing patterns for growth narratives, market position and strategic rationale. The associate can check her slides against each part in turn.